Pausing Claude's use of a service for a while and restoring it afterward works only if you hold the secret yourself. Removal of a credential from a Claude Tag Bundle is permanent, so restoring access means adding the credential again and sending its API key, password, or private key from your own copy. No response from the Claude Tag API contains the secret, so you can't read it back first. This applies to the API's delete operation for Bundle credentials, which is in beta and open to Claude Enterprise organizations only.